Anthropic's standard data retention policy governs two kinds of data from the Claude API's Skills feature: the definitions of Skills and their execution data. Having a zero data retention (ZDR) arrangement doesn't change this, because such arrangements don't extend to Agent Skills, which are classed as not eligible for ZDR.